A freelance developer named Tomás is wiring up Zoom sign-in for a client's booking site. He copied one Zoom address into his config and now uses it both for sending people to approve the app and for asking for tokens, and he suspects those two jobs need different addresses.

They do. Zoom OAuth splits the work across two endpoints, a point the OAuth flows guide in the Zoom plugin for Claude (in anthropics/knowledge-work-plugins) tells developers to remember:

- Authorization URL: `https://zoom.us/oauth/authorize`
- Token URL: `https://zoom.us/oauth/token`

The authorization URL is where a user's browser is redirected so the user can click "Allow". The token URL is where the app's server sends a POST request to receive an access token. Tomás needs two config values, one for the browser redirect and one for the server-side POST.